When a new Claude model launches in AWS Regions, customers running Claude on premises will get it in their own AI Factory as well, with the Amazon Bedrock capabilities and APIs matching those in the Regions. Anthropic stated this when it announced its offering for running Claude on AWS-operated infrastructure in a customer's data center, Claude via AWS AI Factories.